**Q: I keep mixing up the keys in our Claude Code gateway rollout. Who is supposed to hold which?**

An LLM gateway rollout for Claude Code involves three credentials:

| Credential | Holder | Placeholder |
| :- | :- | :- |
| Provider credential | The gateway, which forwards it to the upstream provider | None; it is configured on the gateway and never appears in client commands |
| Gateway administrative credential | The administrator, if the gateway product issues one for its admin or test interface | `<gateway-key>` |
| Developer key | Each developer, issued by the gateway | `<developer-key>` |

The rollout checkpoints name the credentials by placeholder so you can tell which one is at fault when something fails.